Leila does security reviews for her company, and a colleague has proposed a service that accepts incoming alerts from an error tracker. Her question is where the code decides whether an incoming request is genuine and worth acting on.

The service is the Sentry autofix quickstart for Claude Managed Agents, and two files cover her question. `src/app.ts` is the webhook route. It performs the signature check, filters the deliveries it receives, and returns a 202 status. `src/sentry.ts` handles the webhook signature and the parsing of Sentry's payload.

Leila reads `src/app.ts` to follow how a request passes through the route, then `src/sentry.ts` for the signature and parsing code. The route deserves that attention because `/webhooks/sentry` is the only path the README advises exposing through a tunnel or proxy.